Placing another Bash earlier on the `PATH` does not change which shell the `bash` tool of a self-hosted Claude Managed Agents (beta) worker uses, because the tool skips `PATH` lookup. It launches one fixed location, and on a macOS host that means commands run in the system Bash 3.2. All workers therefore need a Linux or macOS host that has the shell at `/bin/bash`.